# Five mistakes when unlinking customers

The Claude Platform OAuth revocation endpoint (beta), `https://auth.claude.com/v1/oauth/revoke`, ends connections between your app and customers' Claude organizations. For most refusals it returns HTTP 400 with JSON containing `error` and `error_description`.

**1. Sending two targets to be safe.** A request takes exactly one of `token`, `connection_id`, and `user_profile_id`. None, or more than one, returns `invalid_request`. So does a malformed ID or a credential in the URL query string.

**2. Assuming that `invalid_request` changed nothing.** When a user profile has too many connections for one request, the error is `invalid_request`, yet some connections might have ended. End the rest with each `connection_id`.

**3. Looking for `invalid_client` in the Claude Console.** For the pushed authorization request (PAR) and token endpoints, where the error means an unknown client ID or a failed claims check, your app's **Client authentication history** names the check. It doesn't record revocation requests. Compare the claims of your client assertion, the JWT that your identity provider signs, with the requirements yourself.

**4. Replaying a `503` byte for byte, or trusting only the last list.** A `503` means that the request didn't finish, and what it ended remains ended. Retry with backoff, keeping the parameters but supplying a new client assertion. The retry finishes the job, and its `revoked_connection_ids` leaves out connections that the first attempt ended.

**5. Leaving a profile-wide retry for days.** After a `503`, a `connection_id` request can be retried at any time. A `user_profile_id` request should be retried within a day. A later retry still ends active connections, but it doesn't revoke the remains of connections that the failed request ended, such as their OAuth tokens. Send each stored `connection_id` to revoke those.